**Q: I gave my Claude Code skill a cute name with an icon in it, and now it isn't in the `/` menu. Are some characters off limits?**

Yes, and the name is the thing to check when a skill or custom command is missing from the `/` menu, or when the menu doesn't show the skill's frontmatter `name` (the `name:` field at the top of `SKILL.md`). Claude Code refuses command names and `name` values containing characters such as:

* zero-width spaces or control characters
* private-use or unassigned characters, including icon-font glyphs
* characters that change the direction of surrounding text
* `<` or `>`
* any blank other than a single plain space between words: a no-break space, two consecutive spaces, or a leading or trailing space

If your icon comes from an icon font, that glyph is the likely cause.